**Q: I put our docs site in the sandbox's `allowedDomains`. That's the whitelist for web access, isn't it? Claude Code keeps prompting me anyway.**

The sandbox's `allowedDomains` list doesn't approve fetches. WebFetch, the Claude Code tool that looks things up on web pages, is approved through permission rules, so the prompts continue until you add a WebFetch allow rule to a settings file:

```json
{
  "permissions": {
    "allow": ["WebFetch(domain:example.com)"]
  }
}
```

The link does run in the other direction. A `domain:` allow rule also lets sandboxed Bash commands reach that domain, unless a setting such as the managed `allowManagedDomainsOnly` key makes sandboxing ignore the rule.